"Which fields do I need to model?" asks a developer who is designing a database table for a hotel group's admin tool. The tool mirrors how Claude is configured in each property's Slack channel, and he worries that some columns will be missing from some responses.

The Claude Tag API (beta, header `experimental-claude-tag-2026-10-21`, Claude Enterprise organizations only) has exactly six settings: `enabled`, `instructions`, `model`, `environment_id`, `guest_policy` and `reply_mode`. A response always holds all six, so the table can have six fixed columns and the parser needn't guess which keys arrived.

Requests work the other way: each setting is optional. To switch one property's channel on through Update Slack Channel, the tool sends only that one:

```json
{"settings": {"enabled": true}}
```

The response still lists the other five.